Jun, a designer at Acme Corp, has written the steps Claude should follow when producing branded decks. One question remains: how will Claude know when those steps are relevant?

In a custom skill, a folder of instructions for Claude, the answer sits at the top of `SKILL.md`. The frontmatter, a YAML block between `---` lines, names and describes the skill with two required fields, `name` and `description`:

```markdown
---
name: brand-guidelines
description: Apply Acme Corp brand guidelines to presentations and documents, including official colors, fonts, and logo usage.
---
Use these guidelines whenever you produce a document or deck for Acme.
```

Claude reads the `description` to decide when the skill applies. Once it does, Claude follows the instructions in the body below the frontmatter. Jun therefore states what the skill does and when to use it in `description`, and puts the steps in the body.